**Q: First week with Claude Managed Agents. I created an agent and got an ID back. Am I supposed to hang on to that, and what runs each time after that?**

Yes, save it. The intended pattern has a setup phase and a runtime phase.

Setup happens once: you call `agents.create()` to define the agent, a persisted and versioned configuration, and store the `agent_id` in your config, an environment variable or a database.

Runtime happens on every invocation: you call `sessions.create()` and reference the stored ID. A session is a stateful interaction with that agent, and it also references an environment, the template for its container. In outline:

```
setup (once):         agents.create()  -> store agent_id
runtime (every time): sessions.create(agent={type:..., id: ID})
```

Keep `agents.create()` out of the runtime phase. Repeating it per run leaves orphaned agents, adds create latency and defeats versioning.